**Settings behind Claude Code's MCP policy block message**

`MCP server <name> is blocked by enterprise managed policy` appears when you reconnect or re-enable a blocked server in Claude Code's `/mcp` menu. Any of four settings can trigger it:

* `deniedMcpServers`, when an entry matches the server
* `allowedMcpServers`, when the server doesn't match the list
* `strictPluginOnlyCustomization` with `mcp` locked, which blocks servers configured in `~/.claude.json` and `.mcp.json`
* `disableClaudeAiConnectors`, when the server is a claude.ai connector